**I'm a QA lead, and my team loses a lot of time hopping between the editor and our test dashboards. Someone told me the BrowserStack plugin in the Claude marketplace is supposed to cut down on that by letting us work from the IDE. Did they get that right?**

They did, going by what the plugin claims for itself. The BrowserStack listing in the Claude marketplace says it connects the BrowserStack Test Platform to AI tools a team already works with, and it gives IDEs (integrated development environments), LLMs (large language models), and agentic workflows as examples. Under the heading "Less context switching," the listing describes two mechanisms: all project context stays in one place, and users trigger actions directly from their IDE or LLM.